**Vault object fields in the List Vaults example response**

The example response for List Vaults (`GET /v1/vaults`), a beta endpoint of the Claude API, shows a vault object with seven fields. `id` begins with `vlt_`, and `type` is `"vault"`. `display_name` and `metadata` describe the vault. `created_at` and `updated_at` are timestamps, while `archived_at` is null in this example.

```json
{
  "id": "vlt_011CZkZDLs7fYzm1hXNPeRjv",
  "archived_at": null,
  "created_at": "2026-03-15T10:00:00Z",
  "display_name": "Example vault",
  "metadata": {
    "environment": "production"
  },
  "type": "vault",
  "updated_at": "2026-03-15T10:00:00Z"
}
```